**Repeated first calls in a Claude file upload**

The first call of an upload is the `tools/call` in which Claude sends a file's name, type, size, and digest, but no bytes, to a remote MCP server. In the experimental File Uploads and Downloads extension (`io.modelcontextprotocol/files`), this call can arrive more than once. Each time, the server should respond with a new upload target and a new `requestState`, the string that later links the second call to the upload request.